Offering Claude a weather lookup from Rust starts with a struct, not a JSON document. Declare `GetWeather` with a field `city: String` and the doc comment `/// The city to look up` above it. In the beta Anthropic Rust SDK, the type and the comment together become the tool's input schema through `schemars`. The tool joins a Claude API request through `MessageCreateParams::builder().add_tool(tool)`, after being built with `Tool::for_type`:

```rust
let tool = Tool::for_type::<GetWeather>("get_weather").description("Get the weather in a city");
```